In the job-post-builder skill of Anthropic's Small Business plugin, the role intake defines three fields that describe the work and the candidate. Key responsibilities are three to five things the person will own day to day. Must-have qualifications are hard requirements, namely years of experience, specific skills and credentials. Nice-to-have qualifications are the ones that are preferred but not required.